**How to manage sign-in and updates in Claude Duet for Mac with a configuration profile**

This procedure is for admins who want to control who signs in to Claude Duet for Mac and how the app updates. Organizations can use the app on Team plans, and on Enterprise plans in the private beta.

1. **Create a second profile.** Claude Duet follows only certain limits in Claude Desktop's configuration profile, so other settings need a profile of their own. Set its preference domain to `com.anthropic.aibo.macOS`. The key names are the same ones that Claude Desktop uses.

2. **Limit sign-in to your organizations.** Add `forceLoginOrgUUID` and list the organizations you want to permit. Users outside the listed organizations can't sign in.

3. **Decide on multiple accounts.** Setting `disableMultiAccount` to `true` allows a single account at a time. It also removes the other accounts from the Mac, so tell members before you deploy it.

4. **Decide who handles updates.** Normally the app downloads updates by itself and usually installs them when the member quits. Setting `disableAutoUpdates` to `true` stops automatic updates. The same value disables the Check for Updates command, which leaves members without that manual route, so your organization has to deploy each new version itself.

5. **Enforce the values.** Claude Duet counts a value only when the profile enforces it. A key that is present but not enforced changes nothing.

6. **Reopen the app before testing.** Sign-in limits take effect the next time Claude Duet opens. A copy that was already running when the profile arrived needs to be quit and opened again before you judge whether `forceLoginOrgUUID` is working.